Wei turned off classifier review of planning-stage shell commands in his personal Claude Code settings. It holds on his laptop, but a cloud session seems to take no notice, and he wonders where the value has to live.

The key is `useAutoModeDuringPlan`, which chooses whether the auto mode classifier reviews shell commands in plan mode. Its scope is user, local or managed settings.

```json
{
  "useAutoModeDuringPlan": false
}
```

A `false` in managed settings or passed through `--settings` turns the review off. A `false` in a user or local file can do the same, with two exceptions. Cloud sessions can ignore it, which fits what Wei saw. It also doesn't count when the file is excluded with an option such as `--setting-sources`; ignoring an excluded file needs Claude Code v2.1.314 or later.